Misreading a thread, misjudging what is urgent, and missing an item that comes in between check-ins are three failures that Anthropic says are possible with its always-on agent. Anthropic ties the warning to the product's status as a research preview. The agent concerned is Claude Duet, which runs on Opus 5.5 and takes work handed off by message.